Format and size are the two reasons an artifact from a Claude app's eval run must be downloaded when using the full report of the claude-api skill's hill-climbing workflow. On size, only files under about 2 MB get inlined into `report.html`, and bigger ones remain download links so the report does not balloon. On format, something like a pptx deck or docx document is not rendered by the viewer. It carries the kind `file` and appears as a download chip.